Theta Lake has an integration with the Claude Compliance API, Anthropic's API that lets compliance and security platforms monitor Claude activity. It is aimed at security, compliance, and legal teams that need visibility into how Claude is being used. Through the integration, organizations can apply three Theta Lake capabilities to that usage: Investigation, Analytics, and Regulatory Compliance. The Compliance API itself is available to Claude Enterprise plans and Claude Platform customers.